# MessageDisplay: changing how Claude Code renders assistant text

Most hook events in Claude Code act on prompts, tools, or sessions. `MessageDisplay` acts on presentation. It runs while an assistant message is streaming to the screen and lets a hook substitute different text for what would have been drawn.

Claude Code shows a message in increments. Whenever some newly completed lines are ready to render, it calls the hook once with that batch in the `delta` field and draws the hook's replacement, returned as `displayContent`, in the batch's place. Long messages lead to several calls, while a brief one may need a single call.

Two uses are typical. One is stripping markdown to get a minimal display. The other is transforming the text that an Agent SDK application presents to its users.

The substitution affects the screen alone. The original wording stays in the transcript, Claude continues to see the original, and verbose mode displays it. The hook's reach is also limited to what the assistant writes, so tool results and your own typed text are rendered as they are.

There is no matcher for this event. Any assistant message that streams text triggers it, and a message without text, such as a response made up only of tool calls, does not.

Speed matters in the terminal, where each batch stays off the screen until the hook returns. The default timeout for the event is 10 seconds. Should the hook exceed its timeout or fail, Claude Code falls back to showing the original text.